Which turns in a conversation are hard enough to deserve deeper thinking? A Claude API application has two ways to answer: use the task type if it knows it, or run a classifier. The classifier is not free, and its wrong calls have to be counted along with its cost. Answering that question is the prerequisite for varying effort between user turns, the lever that raises Claude's effort only when needed. Run the eval before keeping it, as with every change that exchanges capability for lower spend.